On a message thread, `message_start` is the streaming event that carries the response `id`, and `message_stop` is the event after which that `id` can be continued from. Message threads are a beta feature of the Claude Messages API (header `message-threads-2026-08-12`) that keeps a conversation on the server so later requests send only new messages. A client can record the `id` as soon as `message_start` arrives, but it should put the value in `previous_message_id` only once `message_stop` has been received. A continue request sent earlier than that can return a 404.